**Q: I assume Claude Duet's browser is just a program on the same cloud computer the agent does its work on?**

It's separate. Anthropic runs your Claude Duet browser in its own dedicated virtual machine in the cloud, apart from the model and apart from the cloud computers the agent works on. The agent drives that browser only through a fixed set of commands, such as open this page, click here, and type this. Those commands cross over to the browser machine, page content comes back, and whatever a site runs stays on the browser machine.